Upgrade troubleshooting comes before rollback when an upgrade of self-hosted Claude Managed Agents fails. A failed upgrade might still be completed, so work through the troubleshooting steps first. Rollback, which takes the deployment from the new release back to the one that ran before, is meant for a different case: an upgrade that causes a problem you can't fix.